**A colleague needs to be put into one of our workspaces, and I'd like to do it in Python and then check who's in there. Is it `members.create`?**

Close, but the Anthropic Python SDK calls it `add`. The method `client.organization.workspaces.members.add(workspace_id, **params)` sends POST /v1/organizations/workspaces/{workspace_id}/members and returns a `WorkspaceMember`. To check the roster afterwards, use `client.organization.workspaces.members.list(workspace_id, **params)`. It sends a GET to that same path and returns `SyncPage[WorkspaceMember]`.

```python
# client is an Anthropic Python SDK client; params holds the request parameters
member = client.organization.workspaces.members.add(workspace_id, **params)
members = client.organization.workspaces.members.list(workspace_id)
```

The workspace ID is the first argument of both methods, and you can pass it positionally.